Six to eight distinct hues is the ceiling for coloring categories before readers get confused. Other data types call for gradients instead: ordered (sequential) values move from light to dark within one hue, while diverging values with a meaningful center use two hues that meet at a neutral midpoint. This matching of scheme to data type is the guidance of the data-visualization skill, part of Anthropic's Data Analyst plugin in anthropics/knowledge-work-plugins.